**How the two integers in `view_range` are read**

`view_range` holds an array of two integers in a `view` call from Claude's text editor tool (`str_replace_based_edit_tool`, Claude Messages API). The first is the start line and the second is the end line. Numbering is 1-indexed, so a file's first line is line 1. An end value of -1 means to keep reading until the file ends.

```json
{"command": "view", "path": "primes.py", "view_range": [16, 22]}
```

This input asks for lines 16 to 22. The parameter is optional, and it applies only when `path` is a file and never to a directory.